**Agent Skills and the Skills API out of beta**

Agent Skills and the Skills API (`/v1/skills`) left beta on the Claude API on August 19, 2026. The `skills-2025-10-02` beta header is no longer required. That includes Messages API requests that load Skills through the `container` parameter. Requests that still send the header continue to work unchanged, so the following line is now optional:

```
anthropic-beta: skills-2025-10-02
```